Flint is a plugin listed in the Claude plugin marketplace for building and managing websites through natural conversation. It works with Flint's AI website builder. The user describes what they want in plain language, and Flint handles both the design and the implementation. The marketplace listing summarizes the plugin in one line: "Build and manage websites with Flint's AI website builder through natural conversation."